Producers using a podcast research app for Mac want a "Searched for…" line at the exact spot in an answer where Claude went to the web. The Swift app uses Claude for Foundation Models, the beta package for Apple's Foundation Models framework on the OS 27 betas.

Within a `Transcript.Response` entry, each server tool call (a tool run on Anthropic's infrastructure) is an empty text segment. The entry's `claudeServerToolActivity(for:)` method returns a `ClaudeServerToolActivity` for such a segment and `nil` for any other:

```swift
for case .response(let entry) in session.transcript {
  for segment in entry.segments {
    if let activity = entry.claudeServerToolActivity(for: segment) {
      if case .webSearch(let search) = activity.content { print("Searched for \(search.query)") }
    } else if case .text(let text) = segment {
      print(text.content)
    }
  }
}
```

One exception applies. When the model also calls a client-side tool in that turn, the server tool's result can land in a later response. The method then returns the call without an `outcome`, and only `session.transcript.claudeServerToolActivities` pairs call and result.